# Worked example: `The database is on /mnt/*` in Claude Science under WSL

Priya ran the Linux version of the standalone Claude Science app under WSL on her Windows laptop, and she also used the Windows app. The app has since closed, with access ending December 16, 2026 (January 8, 2027 for Enterprise). One morning the Ubuntu terminal showed:

```text
The database is on /mnt/*
```

This error means that Claude Science's data folder is on a Windows drive, which it can't use under WSL. The folder held analyses she needed, so she took these steps.

1. She left the folder in place and didn't remove the database. That rule holds even if the message says to move or remove it.
2. She quit the Windows copy. Closing its window leaves it running, so she chose **Quit Claude Science** from its icon's menu in the notification area of the taskbar.
3. Before starting Claude Science again, she copied the whole folder somewhere safe.
4. She contacted Claude support.

To carry on without that work in the meantime, she changed the `data_dir` line of `config.toml` to `~/.claude-science`, the default, which is in her Ubuntu home folder. Someone who uses the `--data-dir` option changes that instead. The old folder stays as it is. Had she picked a folder other than the default, it would have needed to be new and empty, because Claude Science can delete files there that it didn't create.

A colleague had moved his data folder to `~/.claude-science`, and the app opened without his work. His folder had landed inside `~/.claude-science` under its original name. The fix is to avoid moving it again and to contact Claude support.